**`dataclasses.replace` in the hold-first pattern**

`dataclasses.replace` builds the held copy of a customer's tokens in Anthropic's Python refresh sample for Linked billing (Claude Platform OAuth, beta). The copy, with `on_hold=True` and `hold_reason="lost"`, goes to the secret store before any network call, so a process that stops partway through leaves the hold behind and the refresh token isn't sent a second time. The original `tokens` object is untouched, which makes lifting the hold a matter of saving it back.

```python
held = replace(tokens, on_hold=True, hold_reason="lost")
save_tokens(connection_id, held)   # before the POST
# later, when the refresh token is known to be unused:
save_tokens(connection_id, tokens)
```